An eligibility mark for Enterprise Frontier Safeguards (EFS) carries two claims from the platform to Anthropic. The first is that the platform established the customer's eligibility in the way the EFS terms require. The second is that the platform holds the required records. Those records are open to checking, because Anthropic might audit them.